The Verification Portal, Anthropic's site for applying to programs, keeps a page for an Enterprise Frontier Safeguards (EFS, in beta) application made from a vendor's link. During review, that page says when to expect a decision and lists anything the applicant has to answer or try again. The decision itself arrives from Anthropic by email. Companies that intend to use EFS should spend the wait getting ready for the program requirements, which can take time to meet.